Four audio situations have their own event in the Zoom Video SDK for Web, according to the reference table in the partner-built Zoom plugin of Anthropic's knowledge-work-plugins repository. A browser that blocks autoplay produces `auto-play-audio-failed`. A new active speaker produces `active-speaker`. A host asking for an unmute produces `host-ask-unmute-audio`, and a change in the local user's audio state produces `current-audio-change`.

```javascript
client.on('active-speaker', (payload) => {
  if (payload.length > 0) {
    console.log('Active speaker:', payload[0].userId);
  }
});
```